`user.tool_result` and `user.custom_tool_result` are the events that a custom self-hosted worker for Claude Managed Agents (beta) uses to return tool call results. A custom worker is one that you implement by calling the Environments Work endpoints directly. It runs only the tool calls that the session's permission policy allows, and it sends back each result as one of these two events.